**When the privacy-legal plugin sets up a new matter for me, what does the file it writes look like?**

Each matter in the privacy-legal plugin of Anthropic's claude-for-legal repository is described in a file called `matter.md`, written from a template in the matter-workspace skill. The template starts with a work-product header, which is set by the plugin config's `## Outputs` section and differs by role. Next comes the title, `# Matter: [Client] — [short description]`, followed by four fields: Slug (the matter's identifier), Opened (a date in YYYY-MM-DD form), Status, and Confidentiality, which is standard, heightened or clean-team.

Six sections follow: Parties (client and counterparty), Matter type, Key facts, Matter-specific overrides, Related matters and Notes on confidentiality.